The maintainer of an open-source charting library copies each contributor's diff into Claude Code, asks for feedback, and pastes the comments back into the pull request. With contributions growing, the copying takes up her evenings.

Claude can be wired into pull requests, which is the setup to look at in place of manual copying. There are two ways to do this: managed code review and the GitHub action. Both are covered in Claude Code in Action, a Claude Academy course, as part of automating repeat work, alongside scheduled routines and headless mode. The course has 9 lessons and takes about 1 hour. It expects existing use of Claude Code for single prompts plus basic familiarity with Git and the command line.